**Importing tags from a spreadsheet into Claude projects. What should I validate on names and values before I call the Admin API?**

Check each side separately, because project tags (beta) reject them with different `400` codes.

For names, list your organization's tag keys first and compare each name that you plan to put in `tags` with the `key` of a tag key. The match must be exact, so a column header that only resembles the key isn't enough. A name that isn't one of your tag keys fails with `unknown_tag_key`.

For values, each one must follow the rules for values. One that breaks a rule fails with `invalid_tag_value`, and the fix is to send a value that complies. Both codes arrive in `error.details.error_code`, and neither says which tag was at fault.